`~~project tracker` denotes the project tracker category in the Enterprise Search plugin of anthropics/knowledge-work-plugins, acting as a placeholder for the tracker that a user connects. Its included servers are Atlassian (Jira/Confluence) and Asana. Beyond those two, the plugin's CONNECTORS.md lists Linear and monday.com as other options for the category.